# How to get usage data from Claude Desktop with the Enterprise Admin Console

With the Enterprise Admin Console, users' prompts, responses, and files go to your inference provider (the service that answers model requests), as they do with MDM or a bootstrap server. Anthropic holds your user list and saved settings. It holds token and session counts only if you turn on usage analytics.

## Turn on usage analytics

1. Open the **Telemetry & updates** page.
2. Turn on **Report desktop usage to this organization**. The switch is off by default.

While it is on, users' apps report session, token, and estimated-cost counts per user, conversation, and model. No prompt, response, or file content is included.

## Know what else the switch enables

If you allow users to sign in from Claude Code, which is also off by default, Anthropic records the settings downloads that Claude Code makes outside Claude Desktop for those users while the switch is on. A record has the user's Claude account ID, the time, and the Claude Code version, and Anthropic keeps it for 365 days.

## Stop reporting or remove counts

Turning the switch off stops new counts, but those that Anthropic has already received remain. An administrator can delete the stored counts, and Anthropic then keeps a record of that request.

## Send data to your own collector

An OpenTelemetry collector is also configured on **Telemetry & updates**, and it must use an `https://` endpoint. The export goes to your collector only, and Anthropic doesn't store it.